Adding one MCP server to an existing Claude Managed Agents session means sending every server the session should keep along with the new one, because the submitted array is not merged with the old list; it takes its place. Sending `[]` removes all servers, while omitting the field changes nothing. The field is `mcp_servers`, holding `BetaManagedAgentsURLMCPServerParams` entries under `agent` in the beta Update Session call (`POST /v1/sessions/{session_id}`). It works only on a non-running session created from an agent or deployment reference.